The portfolio platform step of the pre-meeting skill in Claude for Financial Advisors reads a system such as Orion Connect, Addepar or Envestnet/Tamarac. It pulls household and per-account data for the review period: holdings, market values, performance vs. benchmark, allocation vs. target and drift, realized/unrealized gains, income and fees, cash balances and large flows. Where the connector exposes reconciliation status, the skill has Claude surface it and flag stale or unreconciled data before quoting balances built on it. Envestnet/Tamarac, for example, returns these fields:

```
reconciliationStatus
lastReconciliationDate
```